Code that should execute when Claude calls a tool goes into a `Run` delegate in the Anthropic C# SDK, while the tool's JSON schema goes into `Definition`. For the beta tool runner, which runs tools automatically, every tool pairs these two members inside a `BetaRunnableTool`.

```csharp
var weatherTool = new BetaRunnableTool
{
    Name = "get_weather",
    Definition = new BetaTool
    {
        Name = "get_weather",
        Description = "Get the current weather in a given location.",
        InputSchema = new InputSchema
        {
            Properties = new Dictionary<string, JsonElement>
            {
                ["location"] = JsonSerializer.SerializeToElement(new { type = "string" }),
            },
            Required = ["location"],
        },
    },
    Run = (toolUse, _) => Task.FromResult<BetaToolResultBlockParamContent>(
        $"Weather in {toolUse.Input["location"].GetString()}: 20°C, sunny"
    ),
};
```